A growth analyst is handed a headline saying the product "Saves 5 hours per week". Nobody can say where the figure came from, and she hopes an automated legal review will prove it for her.

It won't. The marketing-claims-review skill, in the product-legal plugin of Anthropic's claude-for-legal repository, does not substantiate claims. Substantiation is the evidence behind a claim, and the skill identifies which claims need it and who has the data. For a time-saving claim like hers, it looks for a study or customer data with a disclosed sample.

Its output lists the gaps in a table headed "Substantiation needed before ship":

```markdown
| Claim | Need | From whom |
|---|---|---|
| [claim] | [data type] | [PM / data team / eng] |
```

The analyst uses that row to ask the named team for the evidence.